**My understanding is that canceling a `CompletableFuture` only marks it canceled while the HTTP call keeps running. So canceling an async Claude request in Java is pointless, right?**

Not with the Anthropic Java SDK on Java 9 or later. There, canceling the future of an async call also aborts its HTTP request and stops any retries. If a user abandons an operation, you can cancel the `CompletableFuture<Message>` returned by `client.async().messages().create(params)`, where `client` is your `AnthropicClient` and `params` is your `MessageCreateParams`.

Pay attention to the version condition. The SDK supports Java 8 and later, but this cancellation behavior is specified for Java 9 or later, so check your runtime before relying on it.